**Some people in our Legacy ZDR organization send requests without ever choosing a workspace. I assumed those would stay unretained even if our key sits on the default workspace. Right?**

That assumption is wrong. In a legacy zero data retention (Legacy ZDR) organization on Claude Platform, attaching a customer-managed encryption key (CMEK) to the default workspace means you can't turn off data retention there, and requests from people who didn't choose a workspace get no exception.

Using CMEK in a Legacy ZDR organization involves switching the chosen workspace to Standard data retention (30 days), and the attached key locks retention on. If the default workspace should stay on Legacy ZDR, attach the key to a different workspace. Workspaces you don't switch keep Legacy ZDR.